Arjun copies a forty-line stack trace into the prompt for a new background task, and the whole thing shrinks to a short bracketed tag. He worries that Claude will receive only the tag.

Nothing has been lost. In Claude Code's agent view, the research-preview screen opened with `claude agents`, the dispatch input at the bottom collapses large pastes so that it stays on one line. Pasted text longer than 800 characters, or more than three lines, turns into a `[Pasted text #N]` placeholder. The full text is sent when he presses `Enter` to dispatch the session.

Before sending, he decides to trim some irrelevant frames from the trace. To review or edit collapsed text, he pastes the same text again, and the placeholder expands back into the input where he can change it.